# Checklist: keeping your own understanding current while Claude Code writes the code

When Claude Code does much of the implementation, these habits help you follow what was built and why.

**At the start of work in an unfamiliar area**
- [ ] Ask Claude Code for an ASCII diagram of the codebase or of the new protocol.
- [ ] For code that you cannot yet read comfortably, have Claude generate a visual HTML presentation that explains it.

**Before a pull request (PR) goes up**
- [ ] Send "Grill me on these changes and don't make a PR until I pass your test." Claude then has to validate your understanding before anything ships.
- [ ] If the first attempt was mediocre, do not accept it. The Claude Code team suggests "Knowing everything you know now, scrap this and implement the elegant solution."

**After each PR**
- [ ] Have Claude update a notes directory. This advanced pattern comes from one engineer on the Claude Code team, who tells Claude to keep notes for every task and project, refreshed after every PR.
- [ ] Confirm that `CLAUDE.md`, the project's instruction file for Claude, points at that notes directory.

**Over the longer run**
- [ ] Build a spaced-repetition skill. Skills are custom workflows that you add as a `SKILL.md` file under `.claude/skills/<name>/`. When this skill runs, you describe how you understand something, and Claude responds with follow-up questions that fill the gaps.